Version choice for the Claude API code execution tool is worth revisiting with every model adoption, because older tool versions aren't guaranteed to remain compatible with newer models. The steps are to recheck the tool versions and API support, then prefer the newest version the integration supports. `code_execution_20250522`, the Python-only version, is not among the three current ones, and Anthropic's documentation describes how to upgrade from it to the latest version.